Server-side tool injection is what happens when a beta makes the Claude API add a tool itself, as with code execution or the web-search fallback. It matters to preserved thinking because the tool set changes while the request body stays identical. The prefix check, which tests whether the conversation before a replayed thinking block is unchanged, can then see a difference between two requests whose bodies match. Apart from such betas, request headers play no part in the compared prefix.